**Attaching a new toolkit mid-conversation**

Gabriel builds an onboarding assistant in TypeScript with the Claude Agent SDK. He learns which department a new hire belongs to only after the conversation has begun, and at that point he wants to attach the department's folder of extras. His current workaround ends the session and opens another one.

The TypeScript Agent SDK can add a plugin, meaning a local directory of skills, agents, hooks or MCP servers, to a session that is already running. Gabriel calls `reloadPlugins()` on the `Query` object that `query()` returned and lists the directory in the `addPlugins` option. Two conditions apply. Each entry is a `{ type: "local", path }` object whose `path` must be absolute, and the feature requires TypeScript Agent SDK v0.3.301 or later. With `q` as the `Query` object:

```typescript
await q.reloadPlugins({
  addPlugins: [{ type: "local", path: "/home/user/plugins/another-plugin" }]
});
```